Consider a company that calls the Claude API purely for its own use, with no customers reaching Claude through its product or platform. Such a company has no end customer traffic for Anthropic to tell apart, and it doesn't need user profiles. The question that decides whether any organization needs this feature is who its requests are made for.